Omar writes internal documentation and often exports his Claude Code conversations from VS Code to paste into team guides. He would like his choice about Claude Code's whimsical status words to carry through to those exports, and he wonders whether the switch matters outside the terminal.

Claude Code 2.1.333 widened where the built-in verbs mod runs. It now also runs in `-p` mode (`claude -p`), the SDK, Desktop and the IDE extensions. Turning it off now applies to conversations exported from VS Code, which is the case Omar cares about. The same release made the spinner and turn-end words a built-in mod that can be turned off in `/plugin`. With the verbs mod off, the setting holds for the conversations he exports from VS Code afterward.